After sorting the list of public keys alphabetically for a tidy report, an engineer at a solar installer's software team can no longer tell which one is in active use.

The original order carried that information. `GET /v1/compliance/transparency_log/keys`, an endpoint of the Access Transparency transparency log (beta) in the Claude Platform Compliance API, returns a `log_keys` array that is never empty. ECDSA keys come first, followed by keys of other algorithms such as `ml_dsa_65`. Within each algorithm, the leading entry is the key that signs new checkpoints, the log's signed statements. The remaining keys of that algorithm follow from newest to oldest.

The report should keep the served order and mark the first entry for each `algorithm` value as the active signer. For verification itself, position is not needed, because the `key_hash` in a signature line selects the key.